A team that wants Anthropic to operate the Claude API, but wants requests to go through its own Google Cloud project with Google sign-in, is describing Claude Models on Google Cloud (Anthropic managed). Google Cloud controls access in this arrangement, so developers authenticate with Google credentials. One project can serve both Python code and Claude Code, and Claude Code needs three variables in its settings file to use it.